**Storing `call_id` is enough to look up a Zoom Phone call after it ends, isn't it?**

No. The Zoom Phone preflight runbook in the partner-built Zoom plugin, from Anthropic's knowledge-work-plugins repository, assigns different identifiers to different jobs. Persist `call_id` for real-time events. For post-call lookup, persist `call_history_uuid` and `call_element_id`. An integration that handles live events and later retrieves finished calls should therefore save all three. The same step, "Confirm Event/Data Correlation", adds one more requirement: keep idempotency logic for duplicate event deliveries. Idempotency here means that processing the same event twice has the same effect as processing it once.